**Code review: a Python helper that predicts access to the Security posture page**

A team wrote its own helper to predict what a member can do on the Security posture page in claude.ai. It calls no API, and its inputs are typed in by hand for one organization that has Security posture available.

```python
def access(is_owner_or_primary, custom_grants):
    if "Can view" in custom_grants:
        return {"see"}
    if "Can manage" in custom_grants:
        return {"see", "attest", "clear", "toggle"}
    if is_owner_or_primary or "Owner access" in custom_grants:
        return {"see", "attest", "clear", "toggle"}
    return set()
```

**Order is reversed.** When several levels fit a member, the first applies, and the sequence is **Owner**, **Primary owner** or **Owner access**, then **Can manage**, then **Can view**.

**`toggle` is over-granted.** **Can manage** covers seeing, attesting and clearing. It lets a non-Owner attest without being able to turn the page off. Only the top level turns the page off and on.

**Role type is ignored.** Custom roles give page access only when the Members page lists the member's role type as **Custom**. A **User** or **Admin** gets nothing from them.

**The row may not exist.** **Can view** and **Can manage** are settings in the **Security posture** row of the **Admin permissions** tab, which organizations on a HIPAA-ready Enterprise plan do not have. Without it, only the top level gives access.

```python
def access(is_owner_or_primary, role_type, custom_grants, has_row):
    grants = custom_grants if role_type == "Custom" else set()
    if is_owner_or_primary or "Owner access" in grants:
        return {"see", "attest", "clear", "toggle"}
    if has_row and "Can manage" in grants:
        return {"see", "attest", "clear"}
    if has_row and "Can view" in grants:
        return {"see"}
    return set()
```